**Step 1 of the prompt eval workflow: draft the initial prompt**

Step 1 of the prompt evaluation workflow in Claude Academy's Claude with Amazon Bedrock course is writing a basic prompt that you want to improve. The prompt is a template with a placeholder where each test input will go. In Python it can be an f-string:

```python
prompt = f"""
Please answer the user's question:

{question}
"""
```

Here `{question}` is the placeholder for the user's question. This draft serves as the baseline for later versions.